A bakery owner has just installed a command-line tool so Claude can make promo clips of her pastries, and she wonders whether she must paste a key into a file before each job. The tool is the QuickDesign CLI, which Claude operates through the QuickDesign skill in Anthropic's claude-plugins-community repository.

Signing in takes one command:

```bash
quickdesign auth login
```

This starts a browser flow, and it is a one-time step rather than something repeated before every generation. The CLI wraps QuickDesign's hosted models so that a Claude session can produce videos and images from Bash without managing API keys, polling or storage upload. With the login done, commands such as `quickdesign video generate` and `quickdesign image generate` are the next step for her clips.